**Q: Can I pre-warm the cache on the Claude API with a `max_tokens` of 0 while keeping `budget_tokens` in the request? Model is Claude Haiku 4.5.**

No. Cache pre-warming doesn't work with extended thinking, the deprecated mode where `thinking.type` is `"enabled"` and `budget_tokens` gives a thinking budget. The obstacle is that a request with `max_tokens` set to 0 can't carry a budget. The budget rules show why: `budget_tokens` has to be at least 1,024 and also less than `max_tokens`, and no value meets both conditions when `max_tokens` is 0. The restriction applies to Claude Haiku 4.5 and to the other models that support extended thinking.